**Q: So the early stop on verifier voting in math-olympiad applies to every model, Opus included?**

Yes. The math-olympiad skill in anthropics/claude-plugins-official calls this rule the pigeonhole exit, which stops the voting when the outcome is decided, and `model_tier_defaults.md` keeps it for Haiku, Sonnet and Opus alike. The file gives the condition as:

```
inflight >= confirm_needed + refute_needed - 1
```

Here `confirm_needed` and `refute_needed` correspond to the tier's vote thresholds, such as 4 confirms and 2 refutes for Sonnet. Once the condition holds, the file says, the remaining votes carry no information regardless of how they land. Cost is explicitly not the motive for the rule. The stated reason is that launching those votes anyway "is pure latency."